`voyage-multimodal-3.5` includes video support and is described as the first production-grade video embedding model. This rich multimodal embedding model from Voyage AI by MongoDB can vectorize interleaved text, images, and videos, meaning content where those types are mixed together. Call it with `multimodal_embed()` instead of the `embed()` method used for text models. Its context length is 32,000 tokens, and its embedding dimension is 1024 by default, with 256, 512, and 2048 also offered.